**Lecture notes: classification by prompt, with support tickets as the case**

Classification assigns an input to one of a set of categories fixed in advance. Routing support tickets fits this definition: Claude reads what a ticket says and places it in a predefined category, which may reflect the type of issue, its urgency, the expertise needed to resolve it, or another relevant factor. With the Claude API, the categories and the rules for applying them are written into a prompt. Anthropic's example routing prompt illustrates three techniques.

**Role.** The prompt tells Claude that it is acting as a customer support ticket classification system. It directs Claude to study the request with care, identify the core intent and needs of the customer, and take into account both what the customer asks for and what worries them.

**Demonstration.** Few-shot prompting means including sample inputs with their desired outputs, which raises accuracy and consistency. The example prompt first works through one request to show the output format. An `<examples>` tag then introduces more cases, numbered through example 9. Every case pairs an input in `<request>` tags with an output like this one:

```text
<summary>The user seeks information in order to leave positive feedback.</summary>
<intent>Support, Feedback, Complaint</intent>
```

**Structure.** The XML tags visible above make the response machine-readable. One regular expression pulls out the summary and another pulls out the intent, which lets a program act on either part separately. Assigning the ticket to a team, for instance, can depend on the intent only.

A developer facing a blank page can run the metaprompt recipe from the Claude Cookbook, which has Claude write the first draft of such a prompt.